Tool result clearing (`clear_tool_uses_20250919`) is a strategy of context editing, a beta Claude API feature, and it removes older tool results as a conversation grows. It has a side effect on prompt caching: any time content is cleared, the cached prompt prefixes are invalidated. The developer pays cache write costs on each clearing. Requests sent afterward can reuse the prefix that was newly cached.